Duplicate deliveries are possible with Claude Managed Agents webhooks: one state change can reach your HTTPS endpoint several times. Without a guard, a handler that notifies a user when a session goes idle could send that notice twice. The fix is to record which events were already handled and skip repeats. A stable key exists for this, since all attempts for an event share one value, found in the `webhook-id` header and in the payload's top-level `id`, read as `event.id`.